**`ENABLE_MEMORY` (Stage 3 of the guided demo)**

`ENABLE_MEMORY` is the switch for Stage 3, the last of the four stages in the guided demo of Anthropic's Agent SDK workshop (`anthropics/agent-sdk-workshop`). When this boolean in `config.py` is on, the agent remembers between runs. The Python file `memory.py` implements the feature with two parts: a memory tool and a context-injection hook. Stage 3 is when the learner peeks at `memory.py`.